About 45 minutes, spread across 4 lessons, is the time commitment for a pK–12 educator who wants Claude Academy's preparation for leading AI fluency training for colleagues. That is far shorter than the roughly 3 hours listed for "AI Fluency for pK–12 educators." The 45-minute, 4-lesson course in the Claude for K-12 collection is "AI Fluency for pK-12 Train the Trainer."